**Q: Since the skill is called canva-creator, I figured my email newsletters would get a Canva design like the Instagram posts do. Will they?**

They won't. In the canva-creator skill of Anthropic's small-business plugin, email rows in the posting calendar skip Canva entirely. Such a row has its asset type marked "Email (text)", and Claude writes the subject, preheader and body as plain prose in Stage 3, the stage where captions are drafted. In the skill's boutique worked example, a Jun 5 email row on the summer linen launch produces an inline draft that starts this way:

```
Subject: Linen that actually breathes
Preheader: New summer styles in — plus a small gift if you grab two.
```

The body follows as ordinary text covering sizes, pockets and the offer.